# What you can and cannot count on in a Message Batch

Code that submits work to the Message Batches API, the asynchronous route for large volumes of Messages requests, should separate firm behavior from hopeful assumptions.

## Safe to rely on

- **Failures stay contained.** When one request fails, the processing of the others is unaffected. The application's job is to check processing status regularly and retry the requests that failed.
- **Requests stay separate.** Each one is processed independently, with no data leakage between requests. Results are available for a limited time, 29 days, and follow Anthropic's data retention policy.
- **The batch stays as submitted.** No update operation exists. To change anything, cancel the batch and submit a new one.

## Not safe to assume

| Assumption | Reality | Response |
| --- | --- | --- |
| Results come back in submission order | Order is not guaranteed | Match on `custom_id`, the label that must be unique for each request in the batch; meaningful values make matching easy |
| The batch finishes | Processing might take up to 24 hours, and many batches complete sooner, but a batch can expire before completing | Expect that some work might need resubmitting |
| Duration is fixed | It depends on batch size, current demand, and your request volume | Poll for status instead of waiting a set time |
| Shared prompts hit the cache | Prompt caching is allowed, but requests can run concurrently and in any order, so hits are best-effort | Treat cache savings as possible, not certain |
| Canceling stops work instantly | Cancellation might not take immediate effect | Poll until the status moves from `canceling` to `ended` |